A developer runs a tutoring assistant that keeps notes on each student between lessons. Some notes seem to go missing, so she reads through the session's events looking for a complaint about storage and finds nothing at all.

Her product uses Claude Managed Agents (beta) with a self-hosted sandbox, where tools execute on her own infrastructure and the SDK's `EnvironmentWorker` (Python, TypeScript or Go) downloads each attached memory store and syncs changes back on an interval. In this setup, a failure to mount a memory store and a failure during background sync are both written to the worker's log. Neither one is reported to the session, which is why the event history looks clean.

The place to diagnose the missing notes is therefore the log output of the worker process on her own host, where mount and sync problems are recorded.